A team behind an invoice-processing service points Claude Platform at an RSA key that already sits in their Azure Key Vault. The check fails, and on inspection the key carries no tags.

Verification of a customer-managed encryption key (CMEK) fails when the key lacks the organization tag, `anthropic-org-<ORGANIZATION_UUID>=true`. The placeholder is the Anthropic organization ID, the UUID without the `org_` prefix, written in lowercase. It can be copied from the Organization page in the Claude Console.

Reusing a key is allowed, provided it receives this tag and is a supported type: 256-bit `oct-HSM` (AES) in a Premium vault, `RSA-HSM` of 3072 bits or more in a Premium vault, or `RSA` of 3072 bits or more in a Standard or Premium vault. The team adds the tag with:

```bash
az keyvault key set-attributes \
  --vault-name <your-vault-name> \
  --name <your-key-name> \
  --ops wrapKey unwrapKey \
  --tags anthropic-org-<ORGANIZATION_UUID>=true
```

This replaces the current version's tags.